Creating, deleting, enabling, disabling or replacing a skill, and finishing a security scan of one, each leave an entry in the Claude Compliance API's activity feed (`GET /v1/compliance/activities`). The entry can identify the skill through `skill_id` and `skill_name`, either of which may be absent or null. The types are `claude_skill_created`, `claude_skill_deleted`, `claude_skill_enabled`, `claude_skill_disabled`, `claude_skill_replaced` and `claude_skill_security_scan_completed`. Skills that work as plugins do not produce these types; their events are logged under `claude_plugin_*` types instead.